**Q: Our supplier may raise prices, we're short two people, and an audit is coming up. How would the risk-assessment skill in Anthropic's Operations plugin classify those worries?**

They fall into three of the skill's six risk categories. A supplier raising prices is a vendor cost increase, which the skill lists under Financial, along with budget overruns and revenue impact. Being short two people is a staffing gap, listed under Operational with process failures and system outages. Any findings from the audit belong under Compliance, which also covers regulatory violations and policy breaches. The other three categories in the skill, which is published in the anthropics/knowledge-work-plugins repository, are Strategic, Reputational and Security.